**How to total evaluation token counts per outcome in Claude Managed Agents (Python)**

Claude Managed Agents (beta) lets a session pursue an *outcome*, a task that a separate grader checks against a rubric after each iteration. This recipe adds up the token counts reported with the grader's verdicts and prints one line per pass.

**1. Read the session's normal events.** Grading has no dedicated feed. `sessions.events.list` and `sessions.events.stream` deliver the three `span.outcome_evaluation_*` types (`start`, `ongoing`, `end`) next to `agent.*` and `session.*` events, so filter on `type`.

**2. Keep the end events.** `span.outcome_evaluation_end` carries a `usage` object with four counts: `input_tokens`, `output_tokens`, `cache_creation_input_tokens` and `cache_read_input_tokens`.

**3. Sum by `outcome_id`.** The function takes events already parsed from JSON into dictionaries.

```python
from collections import Counter, defaultdict

FIELDS = ("input_tokens", "output_tokens",
          "cache_creation_input_tokens", "cache_read_input_tokens")

def tally(events):
    totals = defaultdict(Counter)
    for ev in events:
        if ev["type"] != "span.outcome_evaluation_end":
            continue
        for field in FIELDS:
            totals[ev["outcome_id"]][field] += ev["usage"][field]
        print(ev["id"], ev["processed_at"],
              f"pass {ev['iteration'] + 1}: {ev['result']}",
              ev["explanation"])
    return totals
```

**4. Mind the numbering.** `iteration` starts at 0 on both the start event (scoring begins) and the end event (scoring finishes). The `+ 1` converts it to the count that a person expects.

**5. Read the printed lines beside the totals.** Each end event has its own `id`, a `processed_at` timestamp such as `2026-03-25T14:03:00Z`, and an `explanation` that states the grounds for the verdict in text. A passing verdict might read "All 12 criteria met: revenue projections use 5 years of historical data, ...".